**Long reply chains in cross-session messaging**

Cross-session messaging lets Claude Code sessions send text to one another, and some long reply chains in it can be cut off. When a chain of replies grows long, delivery can stop. One example is a chain that includes a session beyond the current machine, meaning a cloud session or a session on another of the user's machines. To continue the exchange, type a prompt in one of the sessions that belong to the chain.